Keeping the work going after the fellowship year ends requires a plan, and nonprofits that host one of Anthropic's AI-trained fellows are asked to develop it. The other expectations include designating a supervisor for the fellow, giving systems access, and taking part in the host community of practice. Anthropic presents these as part of what it takes to be a great host in Claude Corps.